Oskar wants to write Claude Code settings for one group of data scientists at his energy company. His editor's autocomplete shows neither `create` nor `update` on the Rust client, and he wonders whether group settings are read-only.

They can be written, under a different method name. In the Anthropic Rust SDK, the Claude Code managed settings of an RBAC (role-based access control) group belong to this beta resource:

```rust
client.beta().organization().claude_code().managed_settings().rbac_groups()
```

The write method is `set(RbacGroupSetParams)`, which sends `POST /v1/organizations/claude_code/managed_settings/rbac_groups/{rbac_group_id}`. To read the group's settings, Oskar calls `retrieve(RbacGroupRetrieveParams)`, which sends `GET` to that same path.

Both `set` and `retrieve` return `BetaClaudeCodeRbacGroupManagedSettings` when awaited, and `{rbac_group_id}` names the group in each case.